A translation service sends all model traffic through an in-house gateway that logs each attempt. Its developers want declined Claude Opus 5.6 requests tried again elsewhere, and they prefer the retry to happen inside their application.

Client-side fallback suits that design. A refusal arrives as a Messages API response with `stop_reason: "refusal"`, and the application resends the request to a different model. There are two ways to build it: use the SDK middleware, or write the retry yourself.

Fallback credit, a beta feature, applies to the permitted fallback models. For Claude Opus 5.6 these are `claude-opus-5-5`, `claude-opus-5`, and `claude-opus-4-8`, so the team picks its retry target from those three. The alternative approach is server-side fallback (beta, on supported platforms), which uses the `fallbacks` request parameter.